Margin, in the `quote-build` skill of Anthropic's Claude for Manufacturing plugin, is applied on top of the other cost lines per the configured rules and is always shown as its own line. The skill's instruction is "Never bury margin inside another line." An estimator negotiating with a customer needs to know exactly how much room they have, and a margin folded into the material line is invisible to the estimator and to their manager.